A C++ programmer at a broadcasting company needs her Windows tool to hear back from Zoom about sign-in events and asks what object receives them. In the Zoom Windows Meeting SDK, that object is an authentication listener: a class deriving from `IAuthServiceEvent`. The example in the Zoom plugin (Anthropic's knowledge-work-plugins repository) names its class `MyAuthListener` and overrides these methods, shown with bodies omitted:

```cpp
class MyAuthListener : public IAuthServiceEvent {
public:
    void onAuthenticationReturn(AuthResult ret) override;
    void onLoginReturnWithReason(LOGINSTATUS ret, IAccountInfo* info, LoginFailReason reason) override;
    void onLogout() override;
    void onZoomIdentityExpired() override;
    void onZoomAuthIdentityExpired() override;
    #if defined(WIN32)
    void onNotificationServiceStatus(SDKNotificationServiceStatus status,
                                     SDKNotificationServiceError error) override;
    #endif
};
```

`onAuthenticationReturn` carries the authentication result. `onLoginReturnWithReason` is left empty in the example because it is not used for JWT (JSON Web Token) authentication. `onNotificationServiceStatus` is compiled only under `#if defined(WIN32)`. The listener is attached to the auth service with `SetEvent(new MyAuthListener())`.